The night before meeting investors, a founder starts typing his fourth message to the sales team asking for numbers, and he knows each one pulls someone off their work. Jaclyn Rice Nelson, co-founder and CEO of Tribe AI, described the same urge in Anthropic's case study. CEOs can create a lot of chaos for their teams, she said, and she is constantly tempted to send Slack messages asking for things. Tribe's fix was to build a go-to-market analyst agent with Claude. Nelson said she now just talks to that agent, and she can go into her next investor meeting with all the data at her fingertips. The purpose, in her words: "It's about preserving team focus."